**Worked example: how much of last week's traffic ran in fast mode?**

A team with a Claude Console organization turned on fast mode for some of its requests at the start of February 2026 and wants to compare that traffic with standard traffic. Its reporting already runs on the legacy Usage and Cost API, so the question goes to `/v1/organizations/usage_report/messages`. A new integration would use the Usage and Cost Analytics API, which is in beta.

*Step 1: pick the dimension.* The `speed` dimension separates standard usage from fast mode usage. Its two values are `standard` and `fast`.

*Step 2: group by it.* Grouping uses the `group_by[]` query parameter. The team also wants to see which models carry the fast traffic, so the parameter appears twice, once per dimension.

*Step 3: pick the interval.* Daily buckets (`1d`) suit weekly and monthly reports. Their default limit is 7 buckets and their maximum is 31, so one week fits the default.

```bash
curl "https://api.anthropic.com/v1/organizations/usage_report/messages?\
starting_at=2026-02-01T00:00:00Z&\
ending_at=2026-02-08T00:00:00Z&\
group_by[]=speed&\
group_by[]=model&\
bucket_width=1d" \
  -H "anthropic-version: 2026-10-21" \
  -H "x-api-key: $ANTHROPIC_ADMIN_KEY"
```

The variable holds an Admin API key; a key scoped to a single workspace doesn't work here.

*Step 4: read the result.* The endpoint measures uncached input, cached input, cache creation, and output tokens, so each category can be compared between the two speeds. It also tracks server-side tools such as web search.

*Variation.* To look at fast mode alone, replace `group_by[]=speed` with the filter `speeds[]=fast` and keep `group_by[]=model`. The report then holds only fast mode usage, split by model and by day.